Andre builds props for a community theater. He does his planning on a laptop at home, but backstage he carries only an Android phone. Before relying on Claude to model a prop lantern, he wants to confirm that his subscription includes the capability and that it works on both devices.

According to Anthropic's Dec 21, 2026 announcement, Claude 3D Builds is available in beta on three plans: Pro, Max, and Ultra. If Andre subscribes to one of those, he has access. The feature is offered on the web, in the desktop app, and on iOS and Android. That covers both of his settings, since he can use the web or the desktop app on his laptop and Android on his phone backstage.